"Roll a d20," types Sofia, a freelance web developer, and the agent in VS Code's Copilot Chat answers "14" straight away. No permission prompt appeared and no terminal command ran, even though she had saved instructions telling the agent to use the shell's random number generator.

Those instructions are an Agent Skill, `roll-dice`, stored in `.agents/skills/roll-dice/SKILL.md`. The file may be fine, because tool-use reliability with Agent Skills varies across models. Some models follow skill instructions and run commands consistently, while others may attempt to answer on their own.

When the agent responds without running the skill's terminal command, the fix to try is selecting a different model from the model dropdown in Copilot Chat. Sofia switches models and asks again. If the agent requests permission to run a terminal command, she allows it so that the number comes from the command.